Describing a remote MCP server to Claude's MCP connector (beta) takes a type, an address and a label, plus a token if one is supplied. The type is `"url"`, the address goes in `url`, the label goes in `name`, and `authorization_token` may be omitted. A short label such as `example-mcp` or `docs_2` follows the rule of ASCII letters, digits, hyphens and underscores only; anything else risks a 400 from Claude Opus 5.6 or Claude Sonnet 5.6. These objects make up the `mcp_servers` array, shown here in Python.

```python
mcp_servers=[{"type": "url", "url": "https://example/sse", "name": "example-mcp"}]
```